**How can hotel search count as non-promptable when travelers write whole sentences into it? That seems contradictory to me.**

Look at what comes back. Claude Platform classifies offerings as promptable or non-promptable by what end customers can do, and "limited output" is a reason for the non-promptable label even when people type in their own words. In typical travel search, end customers describe a trip freely, but all they receive is hotels or flights from your inventory. A retail shopping assistant follows the same pattern: shoppers describe what they want in their own words and get matching listings from your catalog. The label depends on the output staying limited. A shopping assistant that also returns Claude's unrestricted replies alongside its listings is promptable.